After switching off the top-level Slack toggle, an IT administrator on an Enterprise plan sees Claude still answering in channels nobody approved. He is building an allowlist for Claude Tag, Claude's Slack presence, where `Enable Claude Tag in Slack` is off and only chosen channels are turned on. The likely cause is a scope, meaning a workspace or channel, that carries its own On setting. On Enterprise, launching setup for a single workspace turns that workspace's switch on, so the workspace scope is the first place to look. To return a scope to `Inherit`, he clicks the `Use inherited setting` link under its enable switch, or uses `Claude Tag version` under `Advanced`. Once every scope with its own On setting inherits, he turns on `Enable Claude Tag in this channel` for each approved channel.